**Q: My input token count jumps once Claude starts searching the web, and it stays high for the rest of the chat. I assumed the search fee covered the results. Is this a bug?**

No, that is how the web search tool is billed on the Claude API. The per-search fee of $10 USD per 1,000 searches does not include the tokens of the results. Search results count as input tokens, and they do so at two points. First, they count while Claude continues to search within a single turn. Second, they count in later turns of the conversation. A chat that began with several searches will therefore show those results in its input tokens on follow-up requests, billed at the standard token prices of your Claude model.